**SOQL string escaping**

Escaping inside a string literal in Salesforce's SOQL query language is done by placing a backslash before the character. The Salesforce REST API reference in Anthropic's claude-tag-plugins repository lists four characters that get this treatment: the single quote, the backslash itself, the percent sign and the underscore.

```
'   →   \'
\   →   \\
%   →   \%
_   →   \_
```

These rules apply to text within string literals, such as a quoted value in a `WHERE` condition.